**Q: We run self-hosted Claude Managed Agents with Docker Compose. How does the container get the agent identity signing key I created in `agent-identity`?**

Three steps give the server the key it uses to sign agent tokens:

1. If the extracted archive has a `compose` directory, move the key's directory there:

   ```bash
   mv agent-identity compose/agent-identity
   ```

2. In `docker-compose.yml`, find the `cma-server` service, delete its `volumes: *server_mounts` line, and uncomment the `volumes:` block beneath it. The service stops reading the `x-server-mounts` list after this edit, so repeat any changes you made to that list in the uncommented block.

3. From the directory that contains `agent-identity`, change ownership:

   ```bash
   sudo chown -R root:root agent-identity
   ```

Skip the third step if you use Docker Desktop on macOS or rootless Docker.